An Enterprise lab technician who can still sign in to the standalone Claude Science app wants personal copies of her plots, her uploaded spreadsheets, and an earlier draft of one figure. These steps need app access, which for Enterprise doesn't extend past January 8, 2027.

- **Files Claude created:** She opens a project, selects its name, then **Download artifacts…**, checks the files she wants (hidden files start unchecked), and selects **Download**. The zip file holds the newest version of each file, without comments. She repeats this per project.
- **Files she uploaded:** In **Files**, she chooses **Download** from the file's menu.
- **The earlier draft:** She opens the file, uses the arrows next to the version number (like v3) to reach it, and selects the **Download** icon. Older versions are marked "(old)" and are downloaded one at a time.